**Glossary for reading an Anthropic C# SDK program**

These terms come up when writing a `Program.cs` that calls the Claude API from C#.

**Top-level statements.** Code written at file level, below the `using` lines, such as `var client = new AnthropicClient();`. Type declarations have to follow them. Any `record`, `class` or `struct` is placed at the bottom of the file, once the last statement is done. A record written above the line that creates the client fails with CS8803, the rule that top-level statements must precede type declarations.

**File-based app.** A .NET syntax marked by a `#!/usr/bin/env dotnet` shebang and directives such as `#:package Anthropic@*`. A `Program.cs` compiled through an existing `.csproj` must contain neither line. If one is present, the build stops with `CS1024: Preprocessor directive expected`.

**Page.** The object that holds one batch of list results. For models, it is obtained with `var page = await client.Models.List();`.

**`Items`.** The models on that single page. A plain `foreach (var m in page.Items)` visits those entries and none from later pages.

**`Paginate()`.** The page method that reaches every page. It is consumed with `await foreach`, which makes it the choice when a program needs all available models:

```csharp
var page = await client.Models.List();
await foreach (var m in page.Paginate())
{
    Console.WriteLine(m);
}
```

**`BetaToolUnion`.** The element type of the array assigned to `Tools` in a request sent through `client.Beta.Messages.Create`. Tool features need this line:

```csharp
Tools = new BetaToolUnion[] { new BetaSomeTool { ... } },
```

`BetaSomeTool` is a stand-in name. A real program substitutes the beta tool class that the feature uses and fills in its fields.